**Running a Managed Agents deployment every weekday morning**

To have a deployment (a configured instance of an agent) run at 9:00 on weekdays in Los Angeles time, combine the cron expression `0 9 * * 1-5` with the timezone `America/Los_Angeles` and the type `cron`. One payload serves both Claude Platform on AWS and Google Cloud (Anthropic managed):

```bash
-d '{"schedule": {"expression": "0 9 * * 1-5", "timezone": "America/Los_Angeles", "type": "cron"}}'
```

Any earlier schedule is overwritten in full. The object that wraps the three values is `schedule`, a body parameter of the beta Update Deployment endpoint, `POST /v1/deployments/{deployment_id}`.